**Q: I'm new to this setup. If developers sign in to Claude Code through our Claude apps gateway, does that mean Anthropic never sees their prompts?**

Not necessarily. Inference data, meaning prompts and completions, travels from the Claude Code CLI to the Claude apps gateway and then on to your upstream, the model provider you configure in the gateway. Whether it reaches Anthropic depends on which upstreams you set up. Anthropic processes requests sent to these:

- the Claude API
- Claude Platform on AWS
- Claude Models on Google Cloud (Anthropic managed)
- Microsoft Foundry

Also note that on Google Cloud's Agent Platform, some Claude models require you to turn on sharing prompts and responses with Anthropic. Check your configured upstreams against this list to get the answer for your deployment.